**Q: I assumed the 2026-10-08 example run in single-agent-loop-kit worked through the entire worklist and ended up at the single-loop version. Did it?**

No, it made exactly one change. That change was the returns fold, which moved the returns subagent of the made-up Tamberwick Home support desk into the main agent and was recorded as variant v1.

The remaining items on the worklist that the audit wrote were not run. Neither was `single_loop/`, the folder in `examples/support-desk` that shows the same agent as a single loop. The as-tool change, where the `diagnostics` subagent is called as a tool, was run later and on its own, and `anthropics/single-agent-loop-kit` keeps its records in `example-run/as-tool/`.